**Q: I assumed I could get the embeddable version of Zoom's web Meeting SDK from the CDN script tags, same as the full-page one. Is that correct?**

No. The Meeting SDK web reference in the partner-built Zoom plugin for Claude notes that the CDN provides `ZoomMtg`, which is Client View, the full-page Zoom meeting experience. The embeddable version is Component View, exposed as `ZoomMtgEmbedded`, and for that you have to use npm:

```bash
npm install @zoom/meetingsdk
```

Component View is also the option that the reference marks as recommended for the Zoom Meeting SDK for Web. If your project loads the SDK only through CDN script tags, Client View is the view available to it.